Resuming a Claude Code session does not repeat the organization's question about turning on dev-mods after a person has said yes, yet a fork is not covered by that yes. The difference is the session id: a resume keeps it, while a fork gets a new id and a new folder. Approval extends to whatever Claude later edits or adds in the approved folder, and a refusal is never stored. The yes lives under the folder in the plugin's `$.store`, or in a file beside the plugins' stores on a cloud session's own machine. This is `sec-default`'s `forceHotReloadPrompt` behaviour.